Nothing announces the moment an HTTP mock loses sight of SDK traffic. With version 1.x of the `anthropic` Python SDK, requests travel over `httpx2` rather than `httpx`, so a tool that intercepts calls by patching `httpx` is now patching a library the SDK does not use for them. Anyone upgrading from 0.x should search the tests for the tools at risk: `respx`, `vcr`, `MockTransport`, and `pytest_httpx` or `httpx_mock`.